**`SKILL.md` size limits for skills served over MCP**

`SKILL.md` is the file that a skill's `uri` points to when an MCP server serves skills to Claude through the MCP Skills extension. The file is limited to 1 MB. Its frontmatter, the YAML header with fields such as `name` and `description`, is limited to 32 KiB as JSON. Claude Code skips the 32 KiB frontmatter limit for a server added directly, for example with `claude mcp add`, so developers need to check that limit on their own.